Testers of a comic-book lettering tool file five bugs against its Go client, which talks to an Anthropic-hosted agent. Updates vanish after a dropped connection. The screen can't tell waiting messages from handled ones. The stop button misbehaves, mounted files cause trouble, and nobody is sure how credentials should be handled.

The agent runs on Claude Managed Agents (beta), and the `claude-api` skill documents a client pattern for each bug:

1. Lossless stream reconnect
2. The `processed_at` queued/processed gate
3. Interrupt handling
4. File-mount pitfalls
5. Credential handling

The skill is an open-source Agent Skill that comes with Claude Code, and Go is one of its eight supported languages. Asking Claude Code to debug the Managed Agents client activates it automatically. The developer can also invoke it with prose:

```text
/claude-api my Managed Agents client loses events after a reconnect
```